With the server archive freshly extracted, the solo developer of a chess-coaching app wants his game-review agent to prove which agent it is to an MCP gateway. He doesn't know what kind of key to generate or where to put it.

Agent identity in self-hosted Claude Managed Agents signs short-lived tokens that name the agent, and its setup creates a 2048-bit RSA key. He runs these commands at the top of the extracted archive:

```bash
mkdir -m 700 agent-identity
openssl genpkey -algorithm RSA -pkeyopt rsa_keygen_bits:2048 -out agent-identity/signing-key.pem
```

Running the key creation and publishing steps a second time can overwrite the key and publish another, and the gateway would then refuse the tokens.

If he prefers not to have the private key in a file, two settings cover that: `key_secret` uses his secret manager, and `kms_key` uses AWS KMS or Google Cloud KMS.